**Q: How much detail do the population, phase and site fields of the Synopsis need in the NIH/FDA protocol template? I have a device study and a long list of hospitals.**

For Study Population, the template bundled with Anthropic's clinical-trial-protocol skill asks for sample size, gender, age, demographic group, general health status and geographic location. Phase takes one of three values, 2, 3 or N/A, and the template notes that phase applies to drugs and biologics, which makes N/A the option for a device study. The hospital list is more than the site field calls for. That field wants a brief description of the planned facilities or participating sites, giving only the general number of sites and whether the study is intended to include sites outside the United States.